# How to print progress and the outcome with the Python Claude Agent SDK

This program runs one prompt through the Claude Agent SDK's agent loop, prints each step and reports how the run ended.

```python
import asyncio
from claude_agent_sdk import query, AssistantMessage, ResultMessage, TextBlock, ToolUseBlock


async def main():
    try:
        async for message in query(prompt="Summarize this project"):
            if isinstance(message, AssistantMessage):
                for block in message.content:
                    if isinstance(block, TextBlock):
                        print(f"Claude: {block.text}")
                    elif isinstance(block, ToolUseBlock):
                        print(f"Tool call: {block.name}")
            if isinstance(message, ResultMessage):
                if message.subtype == "success" and message.is_error:
                    print(f"Error: {message.result}")
                elif message.subtype == "success":
                    print(message.result)
                else:
                    print(f"Stopped: {message.subtype}")
    except Exception as error:
        print(f"Session ended with an error: {error}")


asyncio.run(main())
```

1. **Import the classes.** Python code tells messages apart with `isinstance()`, using classes from `claude_agent_sdk`.
2. **Inspect the assistant content.** Loop over `message.content`. A `TextBlock` has its text in `block.text`, and a `ToolUseBlock` names the requested tool in `block.name`. Expect one block per `AssistantMessage`: the SDK emits a separate message for every content block, the final text-only one included, and messages that belong to one response have the same message ID.
3. **Branch three ways on the result.** Test `is_error` first, because the subtype `"success"` can accompany an error, whose text is then in `message.result`. With `is_error` false, `message.result` is the final output. Any other subtype means the run stopped, and the program prints that subtype.
4. **Catch the exception.** After a single-shot `query()` yields an error result, it raises. The `except` clause also covers connection and process failures, which skip the result branches entirely because they yield no result message.